February 17, 2027 is the nearest tentative retirement date among Active Claude Sonnet models on Anthropic-operated platforms, and it belongs to `claude-sonnet-4-6`. June 30, 2027 follows for `claude-sonnet-5`, then September 28, 2027 for `claude-sonnet-5-5`, and finally December 21, 2027 for `claude-sonnet-5-6`. Each date is a "not sooner than" bound rather than a fixed retirement day. Active is Anthropic's term for a model that has full support and is recommended.